**Upgrading a model in the middle of a product's life**

A support bot built on the Claude API has been tuned on one Claude model, and the team now plans to point it at another. One assumption needs rechecking: how much of the reasoning from past turns carries forward. That amount can't be assumed to match, because each model has its own rule for keeping earlier thinking blocks, the content blocks that hold Claude's reasoning. What was true of retention on the old model has to be confirmed separately for the new one.